Suppose an application has used `claude-sonnet-4-6` (Claude Sonnet 4.6) with stable results and then notices small, unexpected differences in behavior. The weights are not the explanation, because they are fixed for every Claude model ID. Components such as sampling logic, safety classifiers and the request router can be updated while the ID stays the same, and this occasionally has minor visible effects. The most likely cause is thus an update to the serving infrastructure.